The Linux Meeting SDK bot guide in the Zoom plugin (a partner-built plugin in anthropics/knowledge-work-plugins) lists recommended ranges for its four retry settings. Join retry attempts should fall between 3 and 10, and the join retry interval between 30 seconds and 5 minutes. For recovering a connection lost during a meeting, it recommends 2 to 5 reconnect attempts and a reconnect base delay of 1 to 5 seconds.